At the end of a build with the launch-your-agent Claude Code skill, a founder sees the complete model slug, such as `claude-opus-5-5`, in the dashboard and recap, where "Opus-class" alone is not allowed. They also receive congratulations, the reopened overview page, a run log, a table of their Claude Managed Agents primitives with live IDs, and 1–2 extensions tailored to them. Cost goes unmentioned unless they ask, and hygiene problems are fixed quietly, with only those needing the founder's action brought up. The skill that owns this close is `/wrap-up`.